**Q: New to Zoom's API here. My app only needs to display sales deals from Zoom IQ and what's happened on them. What permission should it ask for?**

An OAuth scope is the named permission your app requests, and the read scopes for deals are `iq_deal:read` and `iq_deal:read:admin`. In the classic scope reference that ships with the Zoom plugin in anthropics/knowledge-work-plugins (`classic-scopes.md`), both carry the description "Retrieve ZoomIQ Deal information with activity". Each is associated with three Zoom IQ APIs: List deals, Get deal information, and Get deal activities. The deprecated version of each of those three APIs is listed under both scopes as well.